**My async client has to update its own counters as responses arrive, for a progress display. Did Claude's cookbook review cover that, or is returning results the only option?**

The review in the Claude Cookbook "Memory & context management with Claude Sonnet 4.6" (published May 22, 2025) offered an alternative for Python code that must accumulate results on the instance, such as streaming or progressive updates. Create `self._lock = asyncio.Lock()` in `__init__`, iterate with `asyncio.as_completed(tasks)`, and update the shared fields only while holding the lock:

```python
for coro in asyncio.as_completed(tasks):
    result = await coro
    async with self._lock:
        if "error" in result:
            self.error_count += 1
        else:
            self.responses.append(result)
```

Here `tasks` holds one fetch coroutine per endpoint. The model reserved this design for cases where shared state is absolutely needed and strongly preferred the stateless version, in which `fetch_all()` returns its results directly.